A weather-briefing tool for sailing clubs tells its tide helper, "Reply to the lead agent with your findings and nothing else." The developer opens that helper's feed with live text switched on and sees no words at all until the finished briefing appears.

The prompt explains it. In Claude Managed Agents (beta), previews requested with `event_deltas[]` on a subagent's thread stream cover plain assistant text only. A subagent's reply to its coordinator rides `agent.thread_message_sent`, which is never previewed. A worker that only reports back streams no deltas, even with this correct opt-in on the right thread:

```
GET /v1/sessions/{sid}/threads/{tid}/stream?event_deltas%5B%5D=agent.message
```

Change the subagent's prompt so the order is explicit, for example: "First write the tide summary as a plain message in your own thread. Only after that, report it to the coordinator." The first step is what produces the preview.